**Comparison: Common Responses and the Approach in Anthropic's Financial Services Guide**

Anthropic's financial services guide to building autonomous AI agents sets several familiar ways of operating against the practice it attributes to leading teams. Four contrasts stand out.

**Slow processes versus everyday digital experiences.** Customers can divide a dinner bill on their phones in an instant, the guide notes, yet a new account takes days to open. It argues that people hold a financial institution to the standard of all their other digital experiences, so every friction point nudges them toward a competitor. With acquisition costs high, the guide says, the loss of a loyal customer to a clunky process hits twice as hard.

**More staff versus evolving regulation.** The guide holds that regulatory requirements get more intricate every year and outrun manual compliance processes. Apart from fines, compliance teams lose most of their time to repetitive checks when they could be catching sophisticated threats, and adding people stops being sustainable as the rules change.

**Point solutions versus AI agents.** A point solution patches a single problem. Leading teams, in the guide's account, deploy AI agents instead, which address interconnected challenges while staying within existing constraints.

**Overnight transformation versus targeted wins.** The guide says the teams getting real results are not attempting to change everything at once. Its advice is to start small by choosing one specific pain point, proving the value there, and expanding afterward, so that confidence is built one targeted win at a time.